You targeted a thread that belongs to a workflow run, and it kept going. In a Claude Managed Agents (beta) session with dynamic workflows, that is how interrupts behave: naming a run's thread halts nothing, and no run is ended either. Do not assume that tool calls pending on such a thread get closed, even though those pending on other child threads are. These limits apply to the `user.interrupt` event.